**A colleague told me the Deploy on AWS plugin for Claude checks security each time it ships something, not just on the first run. Is that accurate?**

Your colleague is right. The plugin's listing in the Claude plugin marketplace says that a security check runs before every deployment. Security also enters earlier in the workflow: Deploy on AWS applies security defaults during code generation, when it writes the Infrastructure as Code (CDK or CloudFormation) that defines the AWS resources. That makes two separate points, with defaults applied while the code is being generated and a check performed ahead of each deployment.